A product team was told that Claude could now fetch their Jira tickets, yet Claude has no access from their channel. Their admin had saved a token with scopes inside a newly created bundle and stopped there.

In Claude Tag, a new bundle applies nowhere until places are added to it. A place is a workspace or a channel. The bundle holds the custom connector for the Atlassian gateway, `api.atlassian.com`, and no channel can use its token until the admin chooses where it applies. On the bundle's page, reached from **Organization settings > Claude Tag > Bundles**, the admin does the following:

1. Under **Where it applies**, click **Add place**.
2. Choose a workspace or channel under **Where**, and click **Add**.
3. Click **Save changes** to save the places.

New threads then pick up the connector on their own.